On August 20, 2025, an oral-history project wanted Claude Sonnet 4 to read decades of interview transcripts in a single request and trace recurring names. The project's developer had accounts on the Claude API, Amazon Bedrock, and Vertex AI, and had to decide where to run the job.

The feature in question was the 1M token context window. A context window is the amount of text, counted in tokens, that a model can work with at once. Beta support for a 1M token context window in Claude Sonnet 4 had launched on August 12, 2025, on the Claude API and Amazon Bedrock. Vertex AI was not part of that launch. The 1M token context window became available on Vertex AI on August 26, 2025. On August 20, then, the developer could use the beta on the Claude API or Amazon Bedrock; Vertex AI became an option six days later.